**My `left_click` returns void. How does Claude even know it happened, and can I tack on a note?**

It still gets feedback. In the beta computer toolset for the Python and TypeScript SDKs, any tool apart from `screenshot`, `zoom`, and `cursor_position` may return nothing at all, and Claude reads a brief confirmation such as `Clicked.` for it. This TypeScript method, where `this.display` is your desktop controller, is complete as written:

```typescript
protected override async left_click(
  ctx: BetaToolsetCallContext,
  input: BetaComputerLeftClickInput
): Promise<void> {
  await this.display.click(input.coordinate, input.text);
}
```

To add a note, return one line of text instead. It doesn't replace the confirmation. Claude reads the confirmation first, and your line follows in a separate text block.